A facilities planner is revising a shared office-move plan full of floor diagrams, and coworkers may later use Claude to understand it. Anthropic's doc-coauthoring skill, in the anthropics/skills repository, has a specific step for editing an existing shared document.

Claude is told to read the document's current state through the appropriate integration, then check for images without alt-text, the written description attached to an image. If any are found, the skill has Claude explain that when others use Claude to understand the doc, Claude won't be able to see those images. It then asks the planner whether he wants alt-text generated. Should he say yes, Claude requests that he paste each image into the chat so that descriptive alt-text can be written for it.